Two, then one, then zero: that is how supports printed on a task are meant to fade across a below-level social studies worksheet. Task 1, the Scaffolded stage, carries up to 2 embedded scaffolds. Task 2 is Guided and carries up to 1, while Task 3 and later are Independent with none. The exit ticket, a Mastery check, allows 0–1. Cosmetic variation among equally dense tasks does not count as a fade. The pattern is part of rule R7 in Anthropic's `k12-lesson-differentiation` skill, which also calls for progressive cognitive demand in the task sequence of every level's worksheet.